**How to build and run the hello-world plugin for Claude Code**

These steps reproduce hello-world, the sample in minimal-plugin.md from the plugin-structure skill of the plugin-dev plugin (anthropics/claude-plugins-official repository). The finished plugin has only two files, a manifest and one command.

**1. Write the manifest.** Inside a `hello-world/` directory, create `.claude-plugin/plugin.json`. Only the required `name` field is needed:

```json
{
  "name": "hello-world"
}
```

**2. Write the command.** A Claude Code plugin command is a markdown file in the `commands/` directory. It opens with frontmatter, a block between `---` lines that gives `name` and `description`, and continues with a markdown body of instructions. Create `commands/hello.md`:

```markdown
---
name: hello
description: Prints a friendly greeting message
---

# Hello Command

Print a friendly greeting to the user.

## Implementation

Output the following message to the user:

> Hello! This is a simple command from the hello-world plugin.
>
> Use this as a starting point for building more complex plugins.

Include the current timestamp in the greeting to show the command executed successfully.
```

The body asks Claude for two things: a fixed greeting, and the current timestamp as evidence that the command executed successfully.

**3. Run it.** After installing the plugin, start `claude` and type `/hello`. The sample session looks like this:

```
$ claude
> /hello
Hello! This is a simple command from the hello-world plugin.

Use this as a starting point for building more complex plugins.

Executed at: 2025-01-15 14:30:22 UTC
```

The last line carries the timestamp that the command's instructions request.